Halfway through a trial run, a developer working on the `launch-your-agent` skill notices a confusing step and an instruction that is missing. Two copies of the skill exist on the machine, and she needs to know which one to change and where to write her notes. The CLAUDE.md of anthropics/launch-your-agent sets the routine. During a test, every friction point or missing instruction is logged. Fixes to SKILL.md and its references are made in the repo copy, which the project treats as the source of truth. That copy is then re-synced to `~/.claude/skills/`, where the skill is installed for testing. Test-run logs and outstanding follow-ups do not belong in CLAUDE.md; they are kept in `CLAUDE.local.md`, which is untracked.